`deployment.paused` is a Claude Managed Agents webhook (beta) that fires when a deployment is paused. The pause can come by request, or it can happen automatically when a scheduled run fails with an unrecoverable error, such as an archived subagent or an archived environment. Recoverable failures, including rate limits, do not pause the deployment.